MCP is the abbreviation of Model Context Protocol, which is an open-source standard. Servers built on MCP connect Claude to APIs: an MCP server can link Claude to any API you have access to. Since the standard is open source, other AI assistants and code editors that support MCP are able to use such a server as well.